An agent that tidies product listings for an online furniture marketplace calls Claude eight times per listing. To lower its cost, a developer proposes a 400-token paragraph telling it to skip a redundant catalog lookup, which should avoid about 2,000 input tokens per listing.

In a cost-focused eval hill-climb, the loop that changes an app and reruns a fixed eval each round, a prompt instruction gets priced before it gets tested. Its price is its input tokens per request times the number of requests per case, and that figure is set against the predicted saving. Here the paragraph adds 400 × 8 = 3,200 input tokens per case in order to save roughly 2,000. The candidate disqualifies itself on paper, so the developer drops it without spending an eval round on it.